Converting an escape-room booking system's Claude API resource files to Markdown, Felix treats the text below the frontmatter as a comment area and jots reminders to himself there. In files applied with the `ant apply` CLI command (version 1.30.0 or later), that text is not a comment. The frontmatter is the request body, and the prose fills the text field of the resource's kind:

- For an agent, it becomes `system`, the system prompt.
- For an environment or a memory store, it becomes `description`.
- For a deployment, it becomes the first message, which starts each session.

A reminder left in a deployment file would therefore open every session. Vaults, whose files need CLI version 1.34.0 or later, have no text field at all, so `ant apply` refuses a vault Markdown file that contains prose. Felix should move his reminders elsewhere and leave only frontmatter in the vault file.